**So I have a full page of computation and every line is correct. Why would the math-olympiad presentation pass still flag it?**

Probably for "missing signposts", if the page never says where it is heading. The presentation guide of Anthropic's math-olympiad skill, `presentation_prompts.md`, uses that term for a page of computation with no markers such as "we are reduced to" or "it suffices to show". Correctness is already settled at this stage, since the presentation pass runs on a verified proof. The guide counts the absence of such markers as a flaw because, in its words, "The reader shouldn't have to reverse-engineer your strategy."